The Zoom Apps SDK script loaded from the CDN defines `window.zoomSdk` as a global. The zoom-apps-sdk skill, part of the partner-built Zoom plugin in Anthropic's knowledge-work-plugins repository, warns that redeclaring it with `let zoomSdk` causes a SyntaxError in Zoom's embedded browser, and it recommends a different variable name:

```javascript
// WRONG - causes SyntaxError in Zoom's embedded browser
let zoomSdk = null;
zoomSdk = window.zoomSdk;

// CORRECT - use different variable name
let sdk = window.zoomSdk;
```

Only the CDN approach has this conflict. Importing the NPM package with `import zoomSdk from '@zoom/appssdk';` creates a module-scoped variable, which does not collide with anything.